**What is a system message allowed to contain in `@anthropic-ai/sdk` v1's types?** I thought all roles shared one content type.

They did when `MessageParam` was a single interface. In the Anthropic TypeScript SDK v1 it is `UserMessageParam | AssistantMessageParam | SystemMessageParam`, and the system member is narrower than the other two. Its `content` is a string or text blocks. In `beta`, it can also hold `tool_addition` and `tool_removal` blocks, and it is optional. An image block in a system message therefore no longer compiles. Only the types changed, and most code needs no edits, because a literal that names its role type-checks as it did:

```typescript
{ role: "user", content: "Hello, Claude" }
```